The plan brief of `/math-proof:siege`, the multi-agent skill in the math-proof plugin for Claude Code, is the instruction text given to the judge sub-agent at each round's planning step. It casts the judge as director of a structured multi-round attempt at a hard mathematics problem. In every round the judge composes queries, which are sent independently to what the brief calls "a deep reasoning engine with a very large thinking budget". Results come back as files, and the judge folds what they established into a running summary before it composes the next round.